`client.skills` is the Anthropic Python SDK interface to the Skills API, which manages custom skills (organization-authored expertise packages for Claude). The Claude Cookbook notebook "Building Custom Skills for Claude", published October 15, 2025, stated that the Skills API is generally available in SDK 2.x, so `client.skills` needs no beta header. The client is created with just an API key:

```python
import os
from anthropic import Anthropic

API_KEY = os.getenv("ANTHROPIC_API_KEY")
client = Anthropic(api_key=API_KEY)
```